**Will Claude Code treat any prompt containing "workflow" as a trigger? Also, can I still send `/bug` with nothing typed?**

No on both counts, as of Claude Code 2.1.178. The workflow prompt keyword now triggers only on explicit phrases like "run a workflow" or "workflow:", and an ordinary mention of the word does not set it off. The keyword also got a purple shimmer highlight in that release.

The `/bug` command now requires a description before it will submit. It also stopped using model-refusal text as the title of the GitHub issue.